Execution time billing applies to Claude's code execution tool whenever the API request includes neither `web_search_20260209` (or later) nor `web_fetch_20260209` (or later). The time is tracked separately from token usage and has a minimum of 5 minutes. Every organization receives 1,550 free hours each month. Past that allowance, the rate is $0.05 USD per hour, per container, so one container running for 100 hours beyond the free hours costs $5.00 USD.